**Setting allow, ask, and deny rules for tools in Claude Code**

Claude Code controls tool use with three kinds of permission rule: allow, ask, and deny. To inspect these rules scope by scope, to add or delete one, or to manage the working directories, open the interactive dialog with `/permissions` or its alias, `/allowed-tools`. If you work in the desktop app, make these changes by editing your settings files instead.